**Q: Beginner question: when a Claude API tool is "deferred", when does it actually show up, and what happens to my prompt cache at that moment?**

A tool with `defer_loading: true` is excluded from the initial system prompt. It loads on demand, at the point when tool search (the server tool with types `tool_search_tool_regex_20251119` and `tool_search_tool_bm25_20251119`) returns a `tool_reference` for it.

Your cache survives that load. Tool search can bring in a deferred tool during a conversation without invalidating an existing prompt cache entry.

Place your `cache_control` breakpoints on tools that aren't deferred, since one tool can't carry both properties. The wait tool (`wait_20261101`) doesn't accept `defer_loading`, and the computer use and browser use toolsets take it per member inside `configs`.